The Intuit TurboTax plugin for Claude provides fast federal tax estimates, according to its Claude marketplace listing. The same listing says the plugin helps users discover filing options. Both functions are delivered through what the listing calls "Intuit TurboTax-powered tools." The estimates it describes are specifically federal ones, and the description of them as fast is the listing's own claim.